**Self-check: continue, stop or raise?**

Each question describes a `response` returned by `stream.get_final_message()` in a hand-written streaming tool loop using the Claude API through the Anthropic Python SDK. `stop_reason` is the field that reports why the turn ended, and `messages` is the conversation history.

**1. `stop_reason` is `pause_turn`. Has the task finished?**
No. A server-side tool reached its iteration limit. Record the partial turn and send the request again:

```python
if response.stop_reason == "pause_turn":
    messages.append({"role": "assistant", "content": response.content})
    continue
```

**2. `stop_reason` is `refusal`, yet `response.content` includes a `tool_use` block. Should it run?**
It must not. A refusal may interrupt a tool call in the middle of its input. Leave the loop with `break`.

**3. `stop_reason` is `schema_enforcement_failed`. Is that a normal exit?**
It is a failure: the output never matched the schema. Skip all tools and raise, as in `raise RuntimeError("output never matched the schema")`.

**4. The content is only text. What now?**
Nothing is waiting to be executed, so the loop exits. `end_turn` leads to the same exit.

**5. Tool blocks are present and `stop_reason` is a value the code has no branch for. Run them anyway?**
No. Treat the turn as stopped early and raise an error that includes the reason.

**6. Which value permits execution?**
Only `tool_use`. The calls to run are gathered with:

```python
tool_uses = [b for b in response.content if b.type == "tool_use"]
```

**7. Why doesn't question 1 append a user message?**
A paused turn has no matching `tool_result` turn. The assistant content is appended alone and the request goes out again.